**My JSON parser chokes on the transparency log checkpoint response. Isn't it JSON?**

It is plain text. In the Compliance API's Access Transparency transparency log (beta), `GET /v1/compliance/transparency_log/checkpoint` returns `text/plain` in the C2SP signed note format. An illustrative response with a single signature line:

```text
axt.anthropic.com/25f6429a-3293-49bf-afed-cb312911554b
1207
C6C4HzGRqDNlbu54LWCvpDX0NcB5DRTmLcjM4u5vWUI=

— axt.anthropic.com/25f6429a-3293-49bf-afed-cb312911554b q83vATBFAiEAvL8m…(base64)…
```

Read the body line by line. First is the origin, the log's fixed name `axt.anthropic.com/<organization UUID>`. Next is the tree size as a decimal number, followed by the root hash in base64.

A blank line separates the body from the signatures. Every key that signed the checkpoint contributes one line, which opens with an em dash (U+2014), names the origin and finishes with a base64 value.